**A permission change in the middle of a chat**

An administrator grants a user a new permission, and the harness, which computes its tool list from permissions on every call, sends Claude Haiku 5.5 a different set on the next turn. A flipped feature flag, a newly connected MCP server or plugin, or a schema filled with dynamic values can do the same. Claude Haiku 5.5 has preserved thinking, so the Claude API treats the difference as an edit. Finding these paths is the tool declaration check: can `tools` differ from one request to the next?